A missing pull request comment after a scripted Claude Code ultrareview (research preview) has two possible explanations. The run may have failed, been stopped, or timed out, in which case no post is made. Or the review finished and the post didn't go through; stderr then carries the reason, while stdout keeps the findings for manual posting. On success, the post starts right after the findings print and the link appears on stderr. All of this describes `claude ultrareview` on a `github.com` pull request with `--post`, available from v2.1.227.